Determining what a customer really wants from a support ticket calls for careful analysis, and the prompt sent to Claude asks for it directly: "Please carefully analyze the above request to determine the customer's core intent and needs." That instruction belongs to a clearly defined role, which the ticket routing prompt assigns at its start by describing Claude as a customer support ticket classification system.